**`ANTHROPIC_FOUNDRY_RESOURCE` and `ANTHROPIC_FOUNDRY_BASE_URL`: not both**

`ANTHROPIC_FOUNDRY_RESOURCE` and `ANTHROPIC_FOUNDRY_BASE_URL` must not appear together in Claude Code managed settings that hold a Microsoft Foundry key, meaning `ANTHROPIC_FOUNDRY_API_KEY` or `ANTHROPIC_FOUNDRY_AUTH_TOKEN`. With both set, Foundry requests fail. Administrators who keep a computer's managed settings beside the Enterprise Admin Console should watch for this when adjusting those settings, so that adding one variable doesn't leave the other in place.